**When I delete a Claude Tag Bundle Domain, the response body is empty like most DELETE calls, correct? I wasn't planning to parse it.**

There is a body. When the Delete Bundle Domain method of the beta Claude API succeeds, it answers with HTTP 200 and a `BetaClaudeTagDeletedBundleDomain` object that confirms the deletion:

```json
{
  "bundle_domain_id": "bundle_domain_id",
  "type": "bundle_domain_deleted"
}
```

The object has two fields. `type` is `"bundle_domain_deleted"`, and `bundle_domain_id` is a string holding the identifier that the Bundle Domain had. Watch the naming when you parse it: the request path calls the identifier `domain_id`, while the response field is `bundle_domain_id`.